**Onboarding memo: what to learn after your first Claude stream**

Welcome to the team. You have already run this Python SDK call against the Messages API:

```python
client = anthropic.Anthropic()

with client.messages.stream(
    max_tokens=1024,
    messages=[{"role": "user", "content": "Hello"}],
    model="claude-opus-5-6",
) as stream:
    for text in stream.text_stream:
        print(text, end="", flush=True)
```

The loop prints text as it arrives. Four topics come next.

First, study stop reasons. The end of the loop is not the end of the work, because once a stream completes the application should handle the response's `stop_reason`. A normal finish shows `end_turn` in the `message_delta` event, and our code needs handling for each value that can come back.

Second, learn how thinking is streamed. Thinking output uses its own delta events, `thinking_delta` and `signature_delta`, separate from the `text_delta` events that carry answer text. If the connection breaks while a thinking block is arriving, that block cannot be partially recovered.

Third, read up on fine-grained tool streaming. Tool input reaches the client as JSON, and this feature streams that JSON without server-side buffering. Its purpose is lower latency, so look at it whenever someone reports a lag on tool calls.

Fourth, know when to leave streaming out. Our weekly job that summarizes archived conversations has nobody watching the output appear. Batch processing on Claude Platform fits that case, since it processes large volumes of requests asynchronously when real-time responses are not needed.